`global.anthropic.claude-fable-5-2` is the model ID that calls Claude Fable 5.2 on Amazon Bedrock (bedrock-runtime). It is the exception among the six platforms that offer the model. The Claude API, Microsoft Foundry, Claude Platform on AWS, Claude Models on Google Cloud (Google managed), and Claude Models on Google Cloud (Anthropic managed) all identify the same model as `claude-fable-5-2`, with no prefix.